Saved puzzles in a crossword clue generator are stamped with the Claude Opus 4.x version that wrote them. The developer wants each stamp to link to Anthropic's detailed documentation of that model without maintaining five hand-typed URLs.

The system cards for Claude Opus 4.1, 4.5, 4.6, 4.7 and 4.8 make this possible. Each card documents one model, and all five follow the pattern `https://www.anthropic.com/claude-opus-4-N-system-card`, where N is 1, 5, 6, 7 or 8. In plain Python:

```python
OPUS_4_CARDS = {
    f"Claude Opus 4.{n}": f"https://www.anthropic.com/claude-opus-4-{n}-system-card"
    for n in (1, 5, 6, 7, 8)
}
```

For Claude Opus 4.7 this yields https://www.anthropic.com/claude-opus-4-7-system-card. The explicit tuple matters: a range from 1 to 8 would also produce addresses for N values of 2, 3 and 4, which the Claude Platform "Model cards" page does not list.